**Why does the Anthropic provider still guard my workspace after its resource block is gone? With `prevent_destroy`, removing the block removed the guard.**

The two mechanisms differ on exactly this point. Terraform's `lifecycle { prevent_destroy = true }` stops protecting a resource once you delete the block. The Anthropic Terraform provider reads its `deletion_protection` argument from state, so the protection outlasts the block, and the plan to destroy your `anthropic_workspace` fails.

Reading from state has a second effect: a single apply can't both turn protection off and destroy the resource. If you really want the workspace removed, use two applies. Keep or restore the block, turn `deletion_protection` off and apply. Then destroy the resource in a later apply.